An assistant principal reviewing tiered materials worries that one group's worksheet might quietly carry fewer or easier problems, or that the closing question might be worded differently from sheet to sheet.

The `k12-lesson-differentiation` skill in anthropics/k12-teacher-skills includes a check for this before anything is handed over. Claude is told to read the Claude Docs and the artboards (the printable pages on the Design canvas) back, compare them with `differentiation.json`, the lesson's content file, and fix any mismatch. Each worksheet must set the same tasks the plan says it does: the same number of tasks, with the same numbers and level of thinking. Only the scaffolding and extension differ between groups. The exit ticket must read the same everywhere it appears, whether in the teacher plan or on a group's worksheet.